**Q: Writing an auto-repair function for `` `tool_result` blocks must come before other content `` on the Claude Messages API. Which cases must it handle?**

Two, and the branch depends on where the offending content lives relative to the late result, the `tool_result` sent for an async tool call after its running result.

- **Shared message:** When the text or image is in the same `user` message as the late result, reorder that message so its `tool_result` blocks come ahead of the content.
- **Separate preceding message:** When the content has its own `user` message right before the late result, either relocate it after the results or remove it.

The second branch exists because the API merges consecutive `user` messages. A repair function that only sorts blocks inside the result's own message leaves that case failing with the same 400.